Staff at a ski-rental chain use a Python chatbot for weather checks, and the developer wants a database tool to appear only after a sales question comes in. The Messages API handles this in beta through the `inline-tools-2026-09-15` header. The non-deferred `get_weather` stays in `tools`, and an appended system message defines the new tool by value in a `tool_addition` block.

```python
client = anthropic.Anthropic()

response = client.beta.messages.create(
    model="claude-opus-5-6",
    max_tokens=1024,
    betas=["inline-tools-2026-09-15"],
    tools=[{
        "name": "get_weather",
        "description": "Get the current weather for a location.",
        "input_schema": {
            "type": "object",
            "properties": {"location": {"type": "string", "description": "City name"}},
            "required": ["location"],
        },
    }],
    messages=[
        {"role": "user", "content": "How many skis were rented yesterday?"},
        {"role": "system", "content": [{
            "type": "tool_addition",
            "tool": {"type": "tool_definition", "definition": {
                "name": "db_query",
                "description": "Run a read-only SQL query against the analytics database.",
                "input_schema": {
                    "type": "object",
                    "properties": {"sql": {"type": "string"}},
                    "required": ["sql"],
                },
            }},
        }]},
    ],
)

for block in response.content:
    if block.type == "tool_use":
        print(block.name, block.input)
```

A call from `claude-opus-5-6` to `db_query` arrives as a regular `tool_use` block, so the loop reads it with `block.name` and `block.input`.